# Questions and answers: shaping requests in the TypeScript Agent SDK

**Can the model be told how many tokens it has left for a task?**
Yes. The Claude Agent SDK for TypeScript has an alpha option, `taskBudget: { total: number }`, which sets an API-side budget in tokens. The model receives its remaining budget so that it can pace its tool use and wrap up ahead of the limit.

**What controls reasoning?**
The `thinking` option, of type `ThinkingConfig`. For supported models its default is `{ type: 'adaptive' }`.

**How is the unchanging part of a custom system prompt cached?**
Pass `systemPrompt` as a string array and separate the static text from the per-request text with the exported `SYSTEM_PROMPT_DYNAMIC_BOUNDARY` constant. Users of the `claude_code` preset have a different switch, `excludeDynamicSections: true`, which shifts per-session context into the first user message for better cache reuse across machines.

**How do I stop a session from reusing its first system prompt?**
Set `snapshot: false` to rebuild the prompt on every request. On a custom prompt this takes the `{ type: 'custom', prompt }` form. Both need TypeScript Agent SDK v0.3.257 or later.

```typescript
import { query, SYSTEM_PROMPT_DYNAMIC_BOUNDARY } from "@anthropic-ai/claude-agent-sdk";

const result = query({
  prompt: "Summarize the build log",
  options: {
    systemPrompt: {
      type: "custom",
      prompt: ["You summarize logs.", SYSTEM_PROMPT_DYNAMIC_BOUNDARY, "Branch: main"],
      snapshot: false,
    },
  },
});
```

**What if my prompts contain text that the end user didn't type?**
Set `verbatimPrompts: true` (default `false`). Each user message goes out with `client_composed: true` and is delivered as written. This requires TypeScript Agent SDK v0.3.280 or later and Claude Code v2.1.248 or later, which the bundled version meets. To decide per turn, leave it off and put `client_composed` on individual streamed messages.